**Halftime talking points that arrive in the second half**

A sports broadcaster's Claude API agent digs up player history for commentators during the break. It is thorough, and its notes often land after play has resumed.

When wall-clock time matters, one lever is to tell the model so and show it how much time has elapsed. In Anthropic's published runs, this made tasks finish sooner and cost less per task, with a small cost in score. The broadcaster would state that speed is important, then append the elapsed time as a new message after the newest user message, as a mid-conversation system message where the model accepts one. The `system` prompt is never rewritten for this.

Because some quality is given up, the clock is a tradeoff and not a free win. The published results are directional, so the team should check on its eval that the faster notes remain accurate enough.